Copying a working compaction request and swapping only the edit leaves the wrong beta in place. In the Anthropic Go SDK, `compact-2026-01-12` goes with compaction, while the Claude API's other beta context edits, `BetaClearThinking20251015EditParam` and `BetaClearToolUses20250919EditParam`, depend on a different one. When moving to either clearing edit, change `Betas` on `anthropic.BetaMessageNewParams` to `context-management-2025-06-27`.

```go
// compaction
Betas: []anthropic.AnthropicBeta{"compact-2026-01-12"},

// clear-tool-uses and clear-thinking edits
Betas: []anthropic.AnthropicBeta{"context-management-2025-06-27"},
```